To authenticate a backend that uses the Zoom Realtime Media Streams (RTMS) SDK, a developer supplies two credentials through the environment. The Zoom OAuth Client ID goes into `ZM_RTMS_CLIENT`, and the matching Zoom OAuth Client Secret goes into `ZM_RTMS_SECRET`. Of the SDK variables named by the `zoom-rtms` skill (in the partner-built Zoom plugin, anthropics/knowledge-work-plugins), only this pair is marked required; the webhook server and logging variables are optional.

```bash
ZM_RTMS_CLIENT=your_client_id
ZM_RTMS_SECRET=your_client_secret
```